**Q: I heard auto mode is changing for self-hosted runners. Ours already have server-side checks on, so we can skip the update, can't we?**

No. Claude Code auto mode's checks are moving from Claude Code to the server, and self-hosted runners should be updated before February 16, 2027. Update Claude Code to the latest version, v2.1.345 at minimum, and that includes runners that already have server-side checks on.

Try the update first on one runner in its own test environment. If you use a proxy or gateway, make sure it passes auto mode's checks through. Further steps cover settings that turn the checks off, connection settings, and wrapper scripts. Self-hosted environments are in public beta on Team and Enterprise plans.